**Design note: three controls over automatic context in Claude Code for VS Code**

The Claude Code extension shares some editor state without being asked: by default, Claude sees the file you have open and the text you select. Three controls reduce that, and they differ in scope.

**One message.** When text is selected, the prompt box in the chat panel shows a count of the selected lines with an **X** beside it. Clicking the **X** drops that one selection from your message. The effect is temporary, since the count comes back once you select different text.

**Every selection.** The Attach Selection setting, `claudeCode.attachSelection`, governs whether selected text is sent automatically. Turn it off to stop that. This setting requires Claude Code v2.1.300 or later.

**The open file.** The Attach Open File setting, `claudeCode.attachOpenFile`, governs whether the path of the open file is sent automatically. Once it is off, the file stays out of your messages, with one exception: a message that includes text you selected in that file.

The two settings can be reached through these links:

```
vscode://settings/claudeCode.attachSelection
vscode://settings/claudeCode.attachOpenFile
```

Both are VS Code settings, and their reach goes beyond the chat panel. They also take effect when you run the Claude Code CLI in VS Code's integrated terminal. The two surfaces still differ in one behavior. The chat panel withholds text that you select in some excluded or ignored files, and it is the only surface that does so, which means a CLI session in the integrated terminal does not.